How does a handler confirm that an incoming webhook carries a valid signature before it wakes a self-hosted Claude Managed Agents worker? It uses a signing key whose value starts with `whsec_`. Place that key in the process environment and the SDK picks it up on its own for the beta method `client.beta.webhooks.unwrap()`. The variable to set is `ANTHROPIC_WEBHOOK_SIGNING_KEY`:

```bash
export ANTHROPIC_WEBHOOK_SIGNING_KEY="whsec_..."
```

Deployments that do not rely on webhook-driven wake have no use for this key.